# Comparing the Install Commands for lua-lsp's Language Server

Anthropic's lua-lsp plugin for Claude Code handles files ending in `.lua`, the one extension its README lists as supported. That README gives four one-line commands for installing the Lua language server, one for macOS and three for Linux. Side by side, they look like this:

| System | Tool | Command |
|---|---|---|
| macOS | Homebrew | `brew install lua-language-server` |
| Ubuntu/Debian | snap | `sudo snap install lua-language-server --classic` |
| Arch Linux | pacman | `sudo pacman -S lua-language-server` |
| Fedora | dnf | `sudo dnf install lua-language-server` |

**What stays the same.** Every command names the same package, `lua-language-server`, whichever tool does the installing.

**Where `sudo` appears.** The three Linux commands all start with `sudo`. The Homebrew command for macOS is written without it.

**How the install step is spelled.** Homebrew, snap and dnf use the word `install`. The Arch Linux command uses `-S` with pacman instead.

**Extra flags.** The snap command for Ubuntu/Debian is the only one with a trailing flag, `--classic`.

**How the README groups them.** The macOS command appears under "Via Homebrew (macOS)", and the other three appear together under "Via package manager (Linux)". Ubuntu and Debian share one entry, marked "via snap", while Arch Linux and Fedora each have their own.

The row to use depends on the operating system. The supported extension, `.lua`, is listed once for the plugin as a whole.